A banker has a client meeting tomorrow morning and little time to prepare. She needs a quick read on the client's financial soundness before discussing a new loan. Down the hall, an adviser is helping a company understand how it would look under a rating agency's approach and next to similar firms.

Moody's Credit MCP, on the Claude marketplace, lists a use for each situation. The banker's task is relationship management, where the product is used to quickly evaluate credit health to support informed engagement and credit structuring, meaning how a credit deal is arranged.

The adviser's task is ratings advisory. There, Moody's Credit MCP is used to align issuer details with ratings methodologies and peer benchmarks. The issuer is the company that borrows, and peer benchmarks are comparisons with similar entities.